The Amplitude sign-in route of Claude Tag's Amplitude connector leaves permissions to Amplitude. Amplitude decides what the signed-in user can read and change, and that user's roles and project access apply to every request Claude makes through the connector. The `GET` method restriction, which limits a credential to read requests, belongs to the API key route and covers only that route's key pair. It doesn't apply to the sign-in route.